The cowork-plugin-customizer skill in Anthropic's knowledge-work-plugins repository names four types of changes that Claude makes when customizing a plugin:

1. Placeholder replacements, used in generic setup, such as `~~Jira` → `Asana` or `~~your-org-channel` → `#engineering`. A `~~` prefix marks a template value that needs a real one.
2. Content updates, which modify instructions, skills, workflows or references to match the organization.
3. URL pattern updates, such as `tickets.example.com/your-team/123` → `app.asana.com/0/PROJECT_ID/TASK_ID`.
4. Configuration values, such as workspace IDs, project names and team identifiers.